`stopReason()` is consulted after every response in a manual tool loop written with the Anthropic Java SDK's beta messages API. The loop goes on for as long as the `BetaMessage` reports `BetaStopReason.TOOL_USE`, and it ends on any other value or when no stop reason is present. Repetition is needed because Claude (in this request, `Model.CLAUDE_OPUS_5_6`) can ask for more tools after it receives tool results.

```java
BetaMessage response = client.beta().messages().create(createParamsBuilder.build());

while (response.stopReason().map(BetaStopReason.TOOL_USE::equals).orElse(false)) {
    // Run the requested tools and add the messages to createParamsBuilder.
    response = client.beta().messages().create(createParamsBuilder.build());
}
```